A team lead is writing an onboarding note for colleagues who want to publish artifacts from Claude Code. His draft has a single line: run `/login` and choose **Claude account with subscription**. He assumes that anyone who does so can publish.

The line is correct for the error `Artifacts need a claude.ai login`, which Claude Code shows when it refuses an artifact publish or read because the session has no claude.ai login it can use for artifacts. It is incomplete as a checklist, because artifacts have other availability requirements too, such as plan, model provider, and organization policy.

He adds a second line to the note. It tells colleagues that the claude.ai login is one condition among several, and that they should also check whether their plan, their model provider, and their organization's policy meet the requirements for artifacts.